Every morning Mei, a mobile app developer, starts Claude Code on Amazon Bedrock and switches by hand from Opus to Sonnet before doing anything else. She wants sessions to begin on Sonnet.

Two configurations make Sonnet the primary model, and she needs only one. The first sets `ANTHROPIC_MODEL` to a full Sonnet model ID:

```bash
export ANTHROPIC_MODEL='us.anthropic.claude-sonnet-4-6'
```

The second is for the Invoke API. She sets `ANTHROPIC_DEFAULT_SONNET_MODEL` and makes sure `ANTHROPIC_DEFAULT_OPUS_MODEL` stays unset:

```bash
export ANTHROPIC_DEFAULT_SONNET_MODEL='us.anthropic.claude-sonnet-4-6'
```

This second method has a limit: it works only while allowlist enforcement for the Default model is off. If enforcement is on in Mei's setup, she should use `ANTHROPIC_MODEL`. The change also affects cost, since Opus models carry a higher per-token price than Sonnet models and an unpinned primary model is billed at the Opus rate.